**EFS gives us zero data retention on the Claude API. Surely that makes an EFS workspace safe for PHI?**

It doesn't, and you must not send protected health information (PHI) to a workspace that uses it. Enterprise Frontier Safeguards (EFS), whose zero data retention arrangement is called EFS ZDR and is in beta, is not a HIPAA-eligible service. Your Business Associate Agreement (BAA) with Anthropic does not cover it either.

The arrangement intended for PHI is HIPAA readiness, which applies safeguards such as encryption, access controls, and audit logging, and you don't need zero data retention on top of it.